# How to start adding Events support to an MCP server

These steps follow the Model Context Protocol (MCP) Events extension as accepted in SEP-3415 (created 2026-10-05). Events lets clients subscribe to things that happen in an upstream system.

**1. Read the current requirements.** SEP-3415 is Final and is preserved as a historical record, so it omits any later protocol changes. The current MCP specification and its changelog are authoritative. The Events specification is published in the `ext-events` repository under `specification/beta/events/`. The Tasks and Events Working Group (previously the Triggers & Events Working Group) owns the extension and incubates it in `experimental-ext-triggers-events`.

**2. Target protocol revision `2026-07-28` or later.** Earlier revisions are missing `server/discover`, `subscriptions/listen` and per-request client capabilities, all of which Events needs.

**3. Advertise the extension.** Put its identifier, `io.modelcontextprotocol/events`, in the capabilities returned from `server/discover`:

```jsonc
{
  "result": {
    // Other response fields...
    "capabilities": {
      "extensions": {
        "io.modelcontextprotocol/events": {
          "listChanged": true,
        },
      },
    },
  },
}
```

`listChanged` is optional and defaults to `false`. It states whether the server sends `notifications/events/list_changed`.

**4. Implement `events/list`.** For every event type, provide its name, an `inputSchema` covering the subscription arguments, a `payloadSchema`, and the delivery modes it supports. The modes are poll, push and webhook, and none is mandatory.

**5. Shape the results correctly.** Each result defined by the extension is a standard `Result`, and each must carry `resultType: "complete"`.